**I skipped straight from Claude Code 1.x to 2.x. What actually changed at 2.0, and where did `claude config` go?**

The `claude config` command was removed in Claude Code 2.0.0, released on September 29, 2025. On the additions side, that version brought a native VS Code extension and the `--agents` flag for adding subagents dynamically. It offered `/rewind` to rewind a conversation and undo code changes, and `/usage` to see plan limits. Two keyboard shortcuts were listed as well: Tab toggled thinking, with the choice sticking across sessions, and Ctrl-R searched history. In the same release, the Claude Code SDK took the name Claude Agent SDK.